Three separate needs map to three separate mechanisms on a self-hosted Claude Managed Agents server. Keeping a real secret out of the sandbox while an agent's commands still reach a service calls for environment variable credentials, where the egress gateway supplies the real value in requests and the sandbox has a placeholder. Storing vault credentials in Azure Key Vault, HashiCorp Vault, Google Cloud Secret Manager, or AWS Secrets Manager is the job of the secret manager option. Giving each agent its own access at an MCP server or gateway relies on agent identity, a short-lived signed token naming that agent.